**Giving a single Java call a shorter deadline**

One Claude API call may need a tighter limit than the rest, say 30 seconds against the 10-minute default for non-streaming requests. The Anthropic Java SDK handles this at the call site, where `create` accepts a second argument beside `params`, the `MessageCreateParams` for the request:

```java
client.messages().create(params, RequestOptions.builder().timeout(Duration.ofSeconds(30)).build());
```

The object carrying the per-request timeout is `com.anthropic.core.RequestOptions`.